Prompt caching keeps working alongside the elapsed-time clock, a marker such as `[elapsed 252s]` added to the newest `user` message before each Claude API request, because old clocks are left where they were written. The earlier part of the conversation stays the same, so the cached prefix matches on the following request. The system prompt isn't changed. In a team made of a lead agent and helper agents, all members read one shared clock. Anthropic's measurements with Claude Opus 5.5 used this arrangement.